**My logs show a custom tool executing after my code answered "deny". This is Claude Managed Agents with the Python tool runner. How is that possible?**

Check your `anthropic` package version first. An older version of the Python SDK's session tool runner, `client.beta.sessions.events.tool_runner`, can run a custom tool call even though the call was denied. The runner is the helper that executes allowed custom tool calls for a session and sends back their results, and the latest SDK is the one to use with it.

Upgrade in every environment where the runner is deployed. While you are there, confirm that your own event loop only sends the confirmation for `agent.custom_tool_use` events and leaves the execution of the tool to the runner.